**Q: I've always assumed that a developer approving prompts by hand catches more dangerous commands than Claude Code's auto mode would. Isn't manual approval the safer bet?**

Anthropic's own testing found the opposite. In an August 7, 2026 article, Anthropic reported that in internal evaluations the auto mode classifier, which evaluates each action and blocks potentially harmful ones, caught more dangerous actions than developers did when clicking through permission prompts by hand. Anthropic added that the classifier's performance held up under third-party red-teaming. It reported a speed effect too: because sessions pause less often, Claude works 9x longer between interruptions than under the previous default, a figure that covers all Claude Code usage. These results are Anthropic's claims, and the comparison with developers comes from its internal evaluations.